A Cove session takes place in a visual workspace instead of a single chat thread. When the user asks a question, the AI streams its answers into that workspace in the form of cards. Users can add cards of their own containing text, tables, images, webpages and PDFs. Each element placed there becomes shared context between the user and the AI. Cove is built on Claude models.